Diego has a cleanup script that he asks each colleague to copy into their own setup by hand. He would rather ship it inside the team's Claude Code plugin and have a `PostToolUse` hook run it.

He places the file at `scripts/process.sh` under the plugin root and adds a shell-form hook, one whose `command` is passed to a shell, in `hooks/hooks.json`, the default location for hook configuration:

```json
{
  "hooks": {
    "PostToolUse": [
      {
        "hooks": [
          {
            "type": "command",
            "command": "\"${CLAUDE_PLUGIN_ROOT}\"/scripts/process.sh"
          }
        ]
      }
    ]
  }
}
```

`${CLAUDE_PLUGIN_ROOT}` resolves to the absolute path of the plugin's installed version, so the hook finds the script wherever the plugin is installed. The escaped double quotes around the variable keep a path containing spaces as one word.